**Cloning private repositories without baking keys into the image**

Marta builds the container image for her company's Claude Code self-hosted runners, which run cloud sessions inside the company network. Her draft Dockerfile copies in an SSH key and a `.netrc`, and she dislikes shipping either.

All her team's repositories are on github.com, so the Anthropic git proxy fits. Also called Anthropic-managed git, it lets the runner ask Anthropic to serve git for its sessions. The image then needs no SSH keys, credential helper, `.netrc` or other git credentials for the session itself. When Anthropic serves a user's session, the runner's clone and the session's fetches and pushes go through Anthropic, using the GitHub OAuth token stored for the session's creator.

She adds `--use-anthropic-git-proxy` and keeps the runner in a container, since the flag replaces its user's global git config. Self-hosted environments are in public beta on Team and Enterprise plans.